The BoldTrail plugin for Claude, which connects Claude to a user's BoldTrail account, lists four things as not available: deleting contacts, bulk messaging, property listing search and BoldTrail account settings. Related functions that it does offer include adding and updating contacts, sending a text or an email to a contact, and managing a contact's property search alerts.